Requests to `/v1/agents`, `/v1/sessions` and `/v1/environments` share a data handling status: not eligible for HIPAA, and not eligible for zero data retention (ZDR), with self-hosted deployments under Legacy ZDR as the ZDR exception. These endpoints belong to Claude Managed Agents, which is in beta. The HIPAA ineligibility extends to every Managed Agents sub-feature, so streaming incremental response text with event deltas is covered by it as well.